A procurement lead must recommend a model vendor and wants to see how another company justified the same decision with evidence.

Anthropic's case study on Intercom says the customer service company analyzed millions of real customer conversations before choosing Claude for its AI agent Fin. Three factors decided it. The first was superior performance: Claude consistently outperformed other models in Intercom's evaluations, though the case study names no specific Claude version. The second was reliability and scale, described as enterprise-grade reliability at global scale while Fin handles millions of support queries daily. The third was the strategic partnership with Anthropic.

Fergal Reid, VP of AI at Intercom, put it this way: "We switched to Anthropic because its Claude models are the best at providing high-quality answers to our customers at scale."